**Claude on third-party platforms**

Claude on third-party platforms delivers the full Claude Desktop experience, Cowork included, while model inference goes through one of four routes: Google Cloud's Agent Platform, Amazon Bedrock, Microsoft Foundry, or a gateway you operate. It suits an organization that wants Claude to run through its own cloud provider.